**Q: I added a model to our self-hosted Claude Managed Agents server without specifying an output length. What `max_tokens` goes out with each call, and can I set it as high as I like?**

For a model that you add through `models.settings`, the `max_tokens` field defaults to `64000`. That default doesn't apply when the added ID is a known model's ID followed by a hyphen and more text.

The field sets the `max_tokens` value that the server puts on each model call, and you change it in the model's entry in the settings file. It has a ceiling: the value can't exceed the model's output limit. For a model already in the built-in catalog, omitting the field keeps the built-in value.